**Calling Update Workspace Member with curl**

Update Workspace Member, a beta Claude API organization endpoint, makes a User a workspace admin when it receives `"workspace_admin"` as the `workspace_role`. Set `WORKSPACE_ID`, `USER_ID` and `ANTHROPIC_API_KEY` in the shell, then run:

```bash
curl https://api.anthropic.com/v1/organizations/workspaces/$WORKSPACE_ID/members/$USER_ID \
    -H 'Content-Type: application/json' \
    -H 'anthropic-version: 2026-10-21' \
    -H "Authorization: Bearer $ANTHROPIC_API_KEY" \
    -d '{
          "workspace_role": "workspace_admin"
        }'
```

A 200 response returns a `BetaWorkspaceMember` object showing the role.